When the details about an artifact version are needed and its body is not, the Claude Compliance API offers a metadata-only request. The content body is excluded from what comes back; fetching it takes a separate call to the sibling `/content` endpoint. The metadata request takes the artifact version's ID in its path and is documented under the name "Get artifact metadata":

```
GET /v1/compliance/apps/artifacts/{artifact_version_id}
```